Zoom user events are one category of webhook events in the Zoom plugin's subscriptions reference, part of Anthropic's knowledge-work-plugins GitHub repository. The category has five entries. `user.created` is triggered when a new user is added, `user.updated` when user details change, and `user.deleted` when a user is removed. `user.deactivated` and `user.activated` are triggered when a user is deactivated or activated.